Someone who wants to ask Claude questions about their contracts and see evidence behind the answers can do so through a connection to Ivo. Comparing terms, exploring contracts and pulling extracted data backed by supporting quotes are all part of what that connection offers. The marketplace listing that sets it up in Claude is the plugin named Ivo.